**Leave settings alone after a brief auto mode block**

A short-lived block in Claude Code's auto mode calls for a few seconds of waiting and another attempt, which Claude typically makes itself because it receives the message too. Changing configuration is unnecessary, since a transient failure is unrelated to whether you are eligible for auto mode. When attempt after attempt fails, move on to read-only work and come back to the action afterward. This advice applies to the message saying that the classifier model `is temporarily unavailable, so auto mode cannot determine the safety of` a tool.